`Failed to download binary: The process cannot access the file ... because it is being used by another process` comes from Claude Code's PowerShell installer on Windows. It means the installer couldn't write to `%USERPROFILE%\.claude\downloads`. There are two usual causes: an earlier install attempt that is still running, or antivirus software scanning a partially downloaded binary in that folder.